Sometimes the first migration task for a Claude Enterprise MCP tunnel is a request, with no command to run. The cue is a tunnel page that has no banner and is also missing the **Connect tokens** section. This combination identifies a research preview tunnel whose organization lacks access to MCP tunnels. The account team is who to ask for that access, and a second look at the page follows, since it determines the steps to take.